**Questions to ask before adding Sankey Diagram Maker to Claude**

*What do I have to supply?*
Numbers. With Pagespool's Sankey Diagram Maker plugin, you give Claude the figures you want charted. The plugin's listing in the Claude marketplace suggests the numbers of a budget, of a job search or of your energy use as examples.

*What do I get back?*
You get a Sankey diagram, which is a diagram of amounts moving from their origins to their destinations. According to the listing, the result is meant to be printed or placed in a presentation.

*What comes with the plugin?*
It includes two components. The first is called Pagespool for D3, and the second is called sankey-diagram-maker.

*Does it connect to anything?*
Yes. The Pagespool for D3 component connects to api.pagespool.com.

*Has Anthropic checked who the developer is?*
Sankey Diagram Maker holds the Verified developer tier in the Claude marketplace. A plugin with that tier comes from a developer whose identity Anthropic has verified, and the developer named for this plugin is Pagespool.

*When is it a match for my task?*
It fits when you have a set of amounts, such as a budget's figures, and you want them turned into a Sankey diagram for a printed page or a presentation. The listing on claude.com has an "Add to Claude" link for the plugin.